Investigating complaints, and helping to stop, remove and limit the impact of online risks, is work done in Australia by the government's independent regulator for online safety. Anthropic includes this function in the information it gives Claude users about compliance with the Digital Industry Standard (DIS Standard). The regulator in question is the eSafety Commissioner.